**`disableAutoUpdates` in Claude Duet for Mac**

`disableAutoUpdates`, set to `true` in a configuration profile for the preference domain `com.anthropic.aibo.macOS`, turns automatic updates off in Claude Duet for Mac. The key also turns off Check for Updates, the command that members otherwise reach through Claude Duet > Check for Updates. The organization therefore has to deploy new versions itself. The value counts only when the profile enforces it. Organizations have the Mac app on Team plans, and on Enterprise plans in the private beta.